**Keeping a hook-deferred tool call from running on resume**

When a hook has deferred a tool call in Claude Code, a host may not want that call carried out once the session is picked up again with `--continue` or `claude -p --resume`. Claude Code 2.1.328 gave hosts a way to prevent those commands from running it. The control is an environment variable with this name:

```
CLAUDE_CODE_DISABLE_DEFERRED_TOOL_RESUME
```